**Official Zoom samples as the first debugging step**

The official Zoom samples for the Zoom Video SDK for Windows show correct patterns in four areas: message pump implementation, audio connection strategy, error handling and memory management. The video-sdk/windows skill in the partner-built Zoom plugin for Claude says to always check them before troubleshooting when the SDK behaves unexpectedly. It marks VSDK_SkeletonDemo as the simplest of the samples.